A help-desk software vendor is designing a database table to hold the messages that Anthropic flags in its ticket-reply bot. The developer needs to know which columns to create.

The shape comes from the Safety Cases API (beta, part of the Compliance API), which lets a team read the flagged messages listed in a Safety Case from Anthropic. A message read returns an object whose `type` is `compliance_review_item`. Its other top-level fields are `item_id`, `organization_id`, `created_at`, `content_expires_at`, `workspace_id`, `actor`, `user_profile_id`, `read_reason` and `details`.

The `actor` field records the sender, and `content_expires_at` gives the expiry time. A sample `read_reason` is `{ "type": "safeguards_review" }`.

For a message, `details` has `type` set to `message`, along with `message_id`, `model`, `content` and `content_unavailable_reason`. The stored request and response sit in `details.content`. A natural table uses `item_id` as its key and keeps `details` as JSON.